The OpenTelemetry feature for Claude is marked stable on Microsoft Foundry, Amazon Bedrock, Amazon Bedrock (bedrock-runtime), and Claude Models on Google Cloud (Google managed). None of these four is among the platforms that support API tracing, the option set up in the Claude Console or with the Admin API. SDK tracing, done by the Anthropic SDK, has a platform availability of its own, which is separate from the API tracing list.